A developer who needs to know how a particular prompt performs cannot get that answer from a published model comparison, since no such comparison has seen the prompt. What supplies the answer is a test run on the developer's own cases, producing a number to decide from. That kind of test is called an eval, and Claude Academy teaches it in the course "Introduction to Evals."